Covered Models, such as Claude Opus 5.6, require 30-day data retention unless the organization qualifies to use them with zero data retention. The requirement extends to the beta advisor tool, where an executor model performs a task and consults an advisor model mid-generation. Placing Claude Opus 5.6 in the advisor role brings the same retention condition with it.